**No partial grants of embedded-site origins for custom connectors**

A developer whose MCP App embeds two websites, say an editor and a dashboard, might expect Claude to pass the view one origin and withhold the other. With a custom connector (added to Claude by URL), two correctly written entries arrive together or not at all. This all-or-none rule covers each origin written in an accepted form in the view's `frameDomains` declaration. It applies where embedded sites are available for custom connectors, which is a limited set of organizations and not every conversation.